To show users only the final answer while keeping the model's reasoning for debugging, a Ruby app has to sort the response into two groups. The Anthropic Ruby SDK makes that possible because, with thinking active, the two arrive in separate blocks with separate accessors. Given a `message` returned by `client.messages.create`, a `case` on the block's type does the sorting:

```ruby
reasoning = []
answer = []

message.content.each do |block|
  case block.type
  when :thinking then reasoning << block.thinking
  when :text then answer << block.text
  end
end
```

Reasoning comes from `block.thinking` on `:thinking` blocks, and the answer from `block.text` on `:text` blocks.